**`system` as a list of text blocks**

The `system` parameter of the Claude Messages API accepts a list of text blocks, and that form is how a system prompt is cached manually. Each block has `type` and `text`; adding `"cache_control": {"type": "ephemeral"}` to a block marks it for prompt caching, which caches large context to reduce costs. The value passed as `system` in the Python SDK:

```python
system = [{
    "type": "text",
    "text": "You are an expert on this large document...",
    "cache_control": {"type": "ephemeral"}
}]
```